Shortly after an infrastructure change at an insurance-quote comparison site, the administrator opens a paused agent in the console of the self-hosted Claude Managed Agents server and finds nothing to click to restart it. A missing **Resume** can mean that risk detection, the feature that reviews sessions and can pause agents, is off on the server. He works through the reasons it can be absent from the console:

- The server uses your own authorization service.
- The server is set up for several tenants or to reject calls with no workspace.
- The release doesn't include risk detection.
- `risk_detection.serve` is `false`, or `.env` on Docker Compose sets `CMA_RISK_DETECTION__SERVE`.
- The startup log has `the database has not applied`, `lacks privileges`, or `could not be checked`.
- A proxy doesn't pass `/cma-server/console/features` with the caller's `Authorization` header.